**`"status":"degraded"` and `"status":"not_ready"` from `/cma-server/readyz`**

`/cma-server/readyz`, the readiness endpoint of a self-hosted Claude Managed Agents server, returns `"status":"ready"` once the server is ready. On the Docker Compose stack, query it with:

```bash
curl -s http://127.0.0.1:8400/cma-server/readyz
```

`"status":"degraded"` is harmless for a few seconds directly after start, because the server's first checks are still running. It becomes a troubleshooting matter if it persists. An answer of `"status":"not_ready"` calls for troubleshooting as well.